Regular expressions are doing heavy work in a coffee roastery's wholesale bot: they search Claude's sentences for a bean name and a quantity, then guess which function to call.

With tools in the Claude API, the request arrives already structured as a `tool_use` block:

```json
{
  "type": "tool_use",
  "id": "toolu_01A09q90qw90lq917835lq9",
  "name": "quote_order",
  "input": { "bean": "Huila", "kilograms": 20 }
}
```

Each of the three fields has one job. `name` tells the bot which tool to run. `input` is the object to pass to that tool, and it conforms to the tool's `input_schema`. `id` is unique to this particular block, so the bot keeps it and later sends it as the `tool_use_id` of the `tool_result` block, which is how the quote is matched to the call that asked for it.